A Go client that posts a user message to a Claude Managed Agents session and subscribes afterward will not see, on its stream, any events that occurred in between. Anything earlier than the moment of opening is not delivered there. The fix is the stream-first ordering in the Go SDK's beta session API: `StreamEvents` comes first and `Send` comes second.

```go
// 1. Subscribe
stream := client.Beta.Sessions.Events.StreamEvents(ctx, session.ID, anthropic.BetaSessionEventStreamParams{})
defer stream.Close()

// 2. Then send
_, err := client.Beta.Sessions.Events.Send(ctx, session.ID, anthropic.BetaSessionEventSendParams{
    Events: []anthropic.BetaManagedAgentsEventParamsUnion{{
        OfUserMessage: &anthropic.BetaManagedAgentsUserMessageEventParams{
            Content: []anthropic.BetaManagedAgentsUserMessageEventParamsContentUnion{{
                OfText: &anthropic.BetaManagedAgentsTextBlockParam{Text: "Review the auth module"},
            }},
        },
    }},
})
if err != nil {
    panic(err)
}
```